A team lead spends much of her afternoon talking through release plans with Claude, then switches to her project tracker to update tickets, reply to comments and check recent commits. Her team uses Nulab's Backlog, and she wants to do that tracker work without leaving the chat.

Backlog MCP Server is the plugin that fits her case. It is listed in the Claude marketplace, at claude.com/marketplace/plugins/backlog, and it connects Claude to Nulab's Backlog. With that connection, a user can manage five kinds of things directly from a conversation with Claude: projects, issues, comments, wikis and version-control activity. For the team lead, her tickets fall under issues, her replies under comments, and her commit checks under version-control activity.